**Should my "token only" header removal switch to `Authorization`?**

*Our code removes `X-Api-Key` so requests authenticate with just an auth token. For Claude API version `2026-10-21`, I assume I rename the removed header to `Authorization`?*

Don't rename it; delete that code. In the Python, TypeScript, Go, PHP and Ruby SDK versions for `2026-10-21`, the authentication token rides in `Authorization`, so removing that header would strip the very token you want sent.

A client now holds a single credential, and your job is to confirm that it is the token. Check the environment: when no credential is passed in code and both `ANTHROPIC_API_KEY` and `ANTHROPIC_AUTH_TOKEN` are set, the key is the one chosen. In Python and TypeScript, passing the token explicitly (`auth_token` or `authToken`) makes it the only credential used.